**What should I check before sampling production transcripts for an eval?**

Ask two questions about the data, and ask them before pulling anything. Is there a retention policy that will force you to delete it? Does it contain PII (personally identifiable information) that can't sit in a repo?

Production transcripts and logs are the highest-fidelity source of eval inputs for a Claude-powered app, whether they live in Datadog, a database, S3 or a logging endpoint. Being available today doesn't make them usable in practice, though, since an eval has to be kept and re-run. Find out where the logs live, confirm with the app's owner that a sample may be pulled, and settle both questions first. A yes to either means using a workaround, such as an anonymized sample.